# Decision guide: delete, archive or pause in Managed Agents (Anthropic Python SDK, beta)

Managed Agents objects do not all offer the same ways to be retired. Check which verbs exist for your object under `client.beta` before writing cleanup code.

| Object | `delete` | `archive` | `pause` / `unpause` |
|---|---|---|---|
| Session | yes | yes | no |
| Session resource | yes | no | no |
| Session thread | no | yes | no |
| Deployment | no | yes | yes |

**For a session, you have two choices.** `client.beta.sessions.delete(session_id)` issues DELETE `/v1/sessions/{session_id}` and returns `BetaManagedAgentsDeletedSession`. `client.beta.sessions.archive(session_id)` issues POST `/v1/sessions/{session_id}/archive` and returns `BetaManagedAgentsSession`.

**For one resource on a session, delete it.** `client.beta.sessions.resources.delete(resource_id, session_id=...)` sends DELETE to `/v1/sessions/{session_id}/resources/{resource_id}` and returns `BetaManagedAgentsDeleteSessionResource`. If the resource needs changing instead, `update` posts to that path and returns `ResourceUpdateResponse`, and `retrieve` reads it as a `ResourceRetrieveResponse`.

**For a thread, archive it.** `client.beta.sessions.threads.archive(thread_id, session_id=...)` returns a `BetaManagedAgentsSessionThread`. Besides `archive`, threads have only `retrieve` and `list`, with no create, update or delete method.

**For a deployment, pause or archive it.** `client.beta.deployments.pause(deployment_id)` posts to `/v1/deployments/{deployment_id}/pause`, and `unpause(deployment_id)` posts to `/v1/deployments/{deployment_id}/unpause`. `archive(deployment_id)` posts to `/v1/deployments/{deployment_id}/archive`. All three return the `BetaManagedAgentsDeployment`. The namespace also has `create`, `retrieve`, `update`, `list` and `run`, the last of which returns a `BetaManagedAgentsDeploymentRun`, but no delete method is listed.